**No tracer-provider option on `AnthropicClient` (C#)**

`AnthropicClient` in the Anthropic C# SDK does not take an OpenTelemetry tracer provider as an option. Routing is decided on the provider side. The SDK's spans go to every tracer provider that adds `com.anthropic.sdk.csharp*` with `AddSource`, so the client is constructed without any reference to the provider.

```csharp
using var tracerProvider = Sdk.CreateTracerProviderBuilder()
    .AddSource("com.anthropic.sdk.csharp*")
    .AddConsoleExporter()
    .Build();

AnthropicClient client = new();   // no provider is passed
```